**Exercise: predict the rows of a usage report**

The Claude API's beta endpoint `GET /v1/organizations/analytics/usage` accepts an API key with the `read:analytics` scope or an Admin API key, and it isn't available to organizations with HIPAA readiness enabled. A parent organization sends this request:

```
GET /v1/organizations/analytics/usage?starting_at=2026-03-01T00:00:00Z&ending_at=2026-03-10T14:45:00Z&group_by[]=organization_id&group_by[]=inference_geo&group_by[]=context_window
```

**1. What is each row's `ending_at`?**
It is `2026-03-10T14:00:00Z`. Without `time_bucket_width` the report covers whole hours, so the requested end is rounded down to the hour. The timestamp is RFC 3339 UTC and exclusive.

**2. What if the request omitted `ending_at` and ran in May 2026?**
The end is the earlier of now and `starting_at` plus 31 days, rounded down to the hour: `2026-04-01T00:00:00Z`.

**3. What if `time_bucket_width=1d` were added to the original request?**
Each row's `ending_at` would be the end of that row's own bucket.

**4. What does `group.organization_id` contain?**
It holds the UUID of the child organization that the usage belongs to. Dropping `organization_id` from `group_by[]` makes it null. Children with HIPAA readiness enabled don't appear in the parent's report.

**5. Which values can `inference_geo` take?**
The inference region is `global` or `us`, and it can be null where no region is set. The filter `inference_geos[]=not_available` selects those rows.

**6. A row has a null `context_window`. Is it faulty?**
No. The field gives the context-window pricing tier, `0-200k` or `200k-1M`, and rows without a tier, such as code execution, can be null.